**Q: All I have is a Claude batch ID in an env var. I want to print which items were declined for safety reasons, in Python. Possible?**

Yes, provided the Message Batch has ended. Pass the ID to `client.messages.batches.results()` in the Anthropic Python SDK and loop over the entries. A request declined by a safety classifier has result type `succeeded` and stop reason `refusal`, so both conditions go in the filter:

```python
client = anthropic.Anthropic()
batch_id = os.environ["MESSAGE_BATCH_ID"]

for entry in client.messages.batches.results(batch_id):
    if entry.result.type == "succeeded" and entry.result.message.stop_reason == "refusal":
        print(entry.custom_id)
```

Each printed `custom_id` identifies one refused request. You get IDs here and not prompts, because batch results leave out the original request. To see what was asked, look each ID up in your own records.